# Troubleshooting: the API key goes missing after upgrading the Anthropic Ruby SDK

**Applies to:** the Ruby SDK release that uses Claude API version `2026-10-21`.

**Background.** `Anthropic::Client` now sends the key from `api_key:` or `ANTHROPIC_API_KEY` as `Authorization: Bearer <key>`, the header that `auth_token:` already uses, and no longer in `X-Api-Key`. Two different symptoms trace back to this.

**Symptom 1: a redirected request arrives with no key.** The Ruby SDK removes `Authorization` when it follows a redirect to another origin. A redirect from `http` to `https` on the same host counts as a change of origin. The key now travels in `Authorization`, so it is removed on those redirects as well. Check whether the address your client calls redirects elsewhere, even if only the scheme differs.

**Symptom 2: a proxy or gateway that reads `X-Api-Key` finds nothing.** Change the proxy to use `Authorization`, or move the key back with a middleware, a lambda that receives the request and the next handler:

```ruby
send_x_api_key = lambda do |req, nxt|
  next nxt.call(req) unless req.headers["authorization"] == "Bearer #{api_key}"
  nxt.call(req.with(headers: {**req.headers.except("authorization"), "x-api-key" => api_key}))
end

client = Anthropic::Client.new(api_key: api_key, middleware: send_x_api_key)
```

The guard on the lambda's first line connects the two symptoms. A request that doesn't carry the key, such as one redirected to another origin, passes through untouched, so the middleware doesn't add the key to it.

With `Anthropic::AWSClient`, which has no `middleware:` argument, supply the lambda on each request as `request_options: {middleware: send_x_api_key}`.